**Plan, review or diagnose: choosing a Celigo plugin command**

The Celigo plugin in the Claude marketplace has slash commands that include /celigo-handlebars, /celigo-mapping, /celigo-plan-integration, /celigo-review-config, /celigo-sql, and /celigo-troubleshoot. Three of them are for planning, reviewing and diagnosing work. The choice among them depends on what already exists.

**When there are only requirements, use /celigo-plan-integration.** This command takes the requirements for a new Celigo integration, namely the systems, the data, the schedule, and the error handling, and produces a bottom-up build order. It is design only and creates nothing.

**When there is a configuration to check, use /celigo-review-config.** The user pastes in a Celigo resource config, which can be a flow, export, import, connection, or mapping. The command reviews it and flags issues against best practices.

**When a flow is misbehaving, use /celigo-troubleshoot.** It applies to a Celigo flow that is failing, partial, empty, or stuck. The command reads the flow's runs, errors, and execution logs, finds the root cause, and says what to fix. Its description sets a limit on what it does unasked: "Read-only until I ask for the fix."

Each of the three starts from a different input. Planning works from stated requirements, review works from text that the user supplies, and troubleshooting works from the runs, errors and logs of an existing flow.